An unchanged picture and a replaced sound track are what a user gets after cleaning the speech in a video from their MegaScenes library with one plugin in the Claude marketplace. Nothing visible is altered when the background noise is taken out: the image remains exactly as it was, and the audio is the only part that gets swapped. This behavior on video files is described in the listing for Voice Cleaner, which works on audio files as well.